# Who receives the failure: the caller, the agent, or nobody

Several Claude Platform changes from October 7, 2026 surface in different places, and knowing where to look shortens debugging.

**The caller receives a 400 error.** On Claude Haiku 5.5, code carried over from Claude Haiku 4.5 can be rejected for using manual extended thinking (`budget_tokens`), for setting `temperature`, `top_p`, or `top_k`, or for prefilling the assistant message. A request that sends thinking blocks back after a change to `system`, `tools`, or earlier turns can also return a 400 error. In Claude Managed Agents with `limited` networking, creating a session fails with a 400 error when an enabled web tool's `allowed_domains` holds an entry not within the environment's `allowed_hosts`, and an update that adds such an entry fails too. Matching is strict: an `allowed_hosts` entry covers one exact host unless it starts with `*.`, so `["example.com"]` does not cover `docs.example.com`. Add the host to `allowed_hosts` or drop the `allowed_domains` entry.

**The agent receives an error result.** In a cloud environment with `limited` networking, a `web_fetch` call for a host that `allowed_hosts` does not match returns `url_not_allowed` to the agent. Adding the host fixes the fetch and also opens that host to the sandbox.

**Nobody receives an error.** Adaptive thinking is on by default for Claude Haiku 5.5, so a successful response can start with `thinking` blocks. Their text is omitted unless `thinking.display` is `"summarized"`, which means that a thinking block without text is expected behavior under the default.